Custom data retention in the new unified Claude experience (Chat and Cowork unified, Enterprise plans) deletes data after the retention period ends, not at an exact moment. Deleted data is removed from Anthropic's back-end systems. As with chat, Anthropic may retain content that its trust and safety systems have flagged, or content that the law requires it to keep.